**Lifting a domain block so that a Claude Tag credential can use a host**

Unblocking a host starts with a search: list the Bundles, read their domain entries, and look for a matching block entry, a category that also shows approval-required entries. Before editing, confirm that removing the block is safe everywhere the entry's Bundle applies. Then rewrite the entry with just the hosts that must remain blocked, in place of any wildcard covering yours, or delete it when no such hosts exist. A refused change can be made in claude.ai. These steps address `credential_host_restricted` on credential requests to the Claude Tag API, a beta for Claude Enterprise organizations only.